**My pull request is already open. Can Claude Code just babysit it without reviewing the whole change again? I assumed `/ship` was the only option.**

`/ship` isn't the only one. The Claude Code skill `/steward [pr] [+bot]`, also reachable as `/ship:steward`, watches your open pull request from the current session and pushes fixes for review feedback and failing checks. It works with pull requests on GitHub, GitLab, Bitbucket and Azure DevOps.

The two differ in the review step: `/ship` reviews the change first and then watches, while `/steward` skips that review. When you want the watching to end, run:

```
/steward stop
```